**PayPal in the year-end mode of tax-season-organizer**

The tax-season-organizer skill in Anthropic's Small Business plugin has a year-end mode for preparing a US 1099 list of contractor payments. With PayPal connected, it tells Claude to pull all "Goods & Services" payments the business sent during the tax year, not those it received. Four fields are captured: the recipient's name or email, the total per recipient for the year, the transaction type ("Payment" or "Business Payment") and the date. Personal "Friends & Family" payments, refunds, disputes and transfers to the business's own accounts are excluded.